**Syntax for pointing Claude Code at an MCP resource? And can I use more than one per prompt?**

The format is `@server:protocol://resource/path`: an `@`, the MCP server's name, a colon, then the resource's protocol and path. Two examples:

```text
Can you analyze @github:issue://123 and suggest a fix?
```

```text
Please review the API documentation at @docs:file://api/authentication
```

The first refers to a resource from a server named `github`, and the second to one from a server named `docs`. A single Claude Code prompt can hold several references, including resources from different servers:

```text
Compare @postgres:schema://users with @docs:file://database/user-model
```

Typing `@` opens an autocomplete menu of the available resources. Under `claude -p`, these mentions stay plain text.